An engineering manager deciding whether her team should contribute upstream to the Model Context Protocol (MCP) has two questions about the switch to submitting proposals by pull request. Was it contested among the project's leaders, and did it add security steps her developers must learn?

The record of SEP-1850 (PR-Based SEP Workflow, created 2025-11-20) answers both. SEPs are MCP's proposals, and this one defines how they are authored and reviewed. The MCP Core Maintainers accepted it unanimously in a Discord poll, with 8 yes, 0 no and 0 absent. On security, it states no new considerations beyond the standard code review process for pull requests.

She tells her team to submit proposals as markdown files in `seps/` through ordinary pull request review. SEP-1850 is Final and kept as a historical record; authoritative protocol requirements are in the current specification and its changelog.